Claude Science extends Claude with two things: plugins and interactive viewers. A plugin is a package of skills, connectors, and commands that is added to Claude as one unit. The work takes place in a chat, where Claude writes code and runs it to analyze the user's data. The user then explores the results of that analysis in the interactive viewers.